# Pre-Submission Checklist for Zoom Scribe Batch Transcription

Before sending `POST /aiservices/scribe/jobs` to Zoom AI Services Scribe, Zoom's transcription API, a developer can test the plan against five questions. The answers come from the Scribe API reference in the partner-built Zoom plugin for Claude, which reports its limits as current ones observed in Zoom's sources.

**Are the recordings in a format that Zoom names?** Zoom's docs call out `WAV`, `MP3`, `M4A` and `MP4`.

**Does the input fit the spec?** In the current spec, `input.source` is `S3`. The `mode` is one of `SINGLE`, `PREFIX` and `MANIFEST`. The other input subfields are `uri`, `manifest`, `filters.include_globs`, `filters.exclude_globs` and three AWS credential fields: `auth.aws.access_key_id`, `auth.aws.secret_access_key` and `auth.aws.session_token`.

**Do the counts stay within the limits?** A batch manifest, the list of file URIs, tops out at 1000. A set of 1,200 URIs would exceed that by 200. Globs are wildcard filename patterns, and `include_globs` and `exclude_globs` are each capped at 10 items.

**Is the output described with its own values?** The `output` object has `destination`, `uri`, `layout` and `auth.aws.*` credentials. Its `layout` accepts `SINGLE`, `PREFIX` or `ADJACENT`. Two values are shared with the input `mode`, but `MANIFEST` is listed only for input and `ADJACENT` only for output.

**Does `config` use the batch field names?** The seven listed for batch jobs are `language`, `word_time_offsets`, `channel_separation`, `diarization`, `profanity_filter`, `output_format` and `segmentation_mode`.

One further detail bears on request volume: Zoom's OpenAPI description labels the batch job rate limit `LIGHT`.